**Authentication events** is the Claude Console tab that supplies half of the proof that a spiffe-helper setup for Idira Secure Workload Access (SWA) works. Open `platform.claude.com/keys/workload-identity?tab=history` and look for a successful exchange, meaning that the workload's JWT-SVID (identity token) was traded for an Anthropic access token through Workload Identity Federation. The other half is Claude's reply to a call made from where the workload runs. The setup is confirmed only with both results.